Bolt builds against a company's design system once that system is in place. A user selects it and prompts Bolt to make something, such as a car configurator or a comparison page, and the output follows the company's actual components, typography and spacing. The agent then checks its own work in a review loop. StackBlitz's Dominic Elm compared this step to how a developer would verify output against a Figma file.